Claude Ship's three agents, Code Review, PR Steward and Claude Approvals, are adopted separately, repo by repo. Anthropic names one dependency. An approval policy that uses Claude's review also runs Code Review on that repo, and the policy then decides when Code Review runs there. Such a policy starts billed Code Reviews even in observe mode, the mode in which Claude Approvals posts its decision but approves nothing.